A US company has formed its first subsidiary abroad, and its corporate secretary asks whether the new entity's yearly filings can be set up the same way as the domestic ones. The entity-compliance skill in Anthropic's claude-for-legal corporate-legal plugin treats international jurisdictions as a special case, on the ground that international filings "vary enormously by jurisdiction."

The skill tells Claude to always go through the custom definition flow for them. In that flow Claude asks what type of filing is required, when it is due, what the typical fee is and who the agent is, then saves the answers in the tracker's `custom_jurisdictions` block. The filing type, cadence and fee are to be confirmed with the local filing agent or registered office agent before the tracker is populated, so the secretary's confirmation from that agent comes first.